**Exact field values for the BigQuery entry in the Claude admin console?**

For Claude Desktop on third-party inference, fill in the managed MCP server entry in the Enterprise Admin Console like this:

- **Name**: `BigQuery`
- **Transport**: **Streamable HTTP**
- **URL**: `https://bigquery.googleapis.com/mcp`
- **OAuth**: **Bring your own client**
- **Client ID**: the ID of the Desktop-app OAuth client from your Google Cloud project
- **Client secret**: the secret of that same client
- **Authorization server**: `["https://accounts.google.com"]`

The form opens from the **Connectors** page under **Desktop 3P** when you click **Add → Blank** under **Managed MCP servers**. Note that the authorization server value is written as a list, with the square brackets and quotes. Finish with **Save changes**.